Dismissing a rival or exaggerating its flaws is ruled out when Claude assesses competitors with the product-management plugin from anthropics/knowledge-work-plugins; the assessment has to be honest and rest on evidence. Customer praise and areas of genuine excellence count as strengths, while customer complaints and shortfalls count as weaknesses. This guidance governs the Strengths and Weaknesses part of briefs produced by the competitive-brief skill.